**When self-hosted runners should start using the proxy**

Self-hosted runners that already serve Claude Code sessions should stay off the proxy until preparation is finished. That work means building a runner image that trusts the proxy's CAs and getting the required runner settings ready. You also review the git and GitHub limits, the paths around the proxy that sessions still have, and, before any session traffic flows, what Anthropic receives and how to limit it. The move onto the self-hosted Agent Proxy (public beta) happens at one moment: when the runners are switched to the runner egress rule.